Bids move quickly at a livestock auction, and the auctioneer's assistant on Claude Sonnet 5.5 can't stop to condense its history. The developer built a background job that summarizes older lots while new turns arrive, then swaps the summary in. Every swap costs the model its reasoning.

On Claude Sonnet 5.5, preserved thinking makes the Claude API check each `thinking` block against the messages before it, so a client-side swap counts as an edit to something already sent. Without a beta, background compaction has no natural append-only form, meaning one that leaves sent content unchanged. On-demand compaction, beta `compact-2026-09-04`, provides that form for background compaction and for keep-tail compaction, where recent turns stay verbatim.

Before building on it, the developer should check the Compaction and preserved thinking page, which names the supported models and platforms, then measure it as one more scheme beside the current one.